**I'm writing a strict parser for the enforcement fields on Claude API user profiles. What should happen when a value shows up that isn't in my enum?**

Map it to a fallback, because Anthropic can add values. `enforcement_status` summarizes a user profile's open restrictions and bans, and `enforcement_actions` lists them. For a value you don't recognize, use these defaults:

| Field | Fallback |
| --- | --- |
| `enforcement_status` | `restricted` |
| `enforcement_actions[].type` | `restriction` |
| `enforcement_actions[].reason` | `unspecified` |
| `enforcement_actions[].action` | `null` |

An unfamiliar status is thus handled like a restricted profile, and an unfamiliar action type like a restriction.